Stable join and start behavior comes before a custom interface when embedding the Zoom Meeting SDK in React Native. The developer first uses the default (full) UI, and switches to a custom UI only once the app joins and starts meetings reliably. This recommendation appears under the integration-surface check of the Meeting SDK React Native preflight runbook, part of the partner-built Zoom plugin for Claude.